**Platforms covered by Viberate music data**

The Viberate music data plugin for Claude covers seven channels, by the account of its Claude marketplace listing. Six are named services: Spotify, YouTube, TikTok, Instagram, Deezer and Shazam. The seventh is radio. The listing describes its streaming numbers, social metrics, playlist placements, audience geography and chart rankings as spanning these channels for millions of artists and tracks.